Render machines in an animation studio's basement hold the scene files and the in-house command-line tools. A pipeline developer wants Claude to diagnose failed frames there and wonders whether that means installing the model on those machines.

It does not. A self-hosted sandbox in Claude Managed Agents (beta) splits the work in two. Claude keeps running on Anthropic's side, where it determines which tool to call next. On the studio's infrastructure, the developer runs a program called a worker. The worker carries out the agent's bash and file tool calls on the studio's machines and sends every result back. When Claude decides to list a frame directory, the worker runs that command locally and returns the output. A worker can serve custom tools as well, so the studio could expose a tool of its own for requeuing a frame.